# How to write ledger lines as the judge in `/math-proof:siege`

The siege skill in the math-proof plugin for Claude Code has its judge keep a ledger of numbered claims. A locator such as `round3_q2` names the query that produced a result. Four kinds of entry follow fixed conventions.

**Record a settled goal.** From round MIN_ROUNDS on, once a complete written proof of the goal is in hand, enter it in the same step that composes its verify queries:

```
PROVED: [GOAL] …
```

Use `REFUTED: [GOAL] …` for a disproof, and put nothing between the status word and the tag. A proof certified by fewer than two verify queries still needs one audit wave before you conclude.

**Record a certification.** Each [AUDIT] line comes from a separate verify query that checked the complete written proof chain, never a sketch or outline. Name that query's locator and cite the [GOAL] line, or a line it cites, as "entry 12" or "#12". At least one [AUDIT] line must cite the [GOAL] line itself.

**Record the missing statement.** From round ESC_ROUND on, the summary names the one unproved statement that the proof chain still needs. Enter it as an OPEN line with locator `roundN_plan`, N being the current round, when you first state it and whenever its wording changes. On a change, also RETRACT the OPEN line of the old wording. In the summary, add your own sketch of at most fifteen lines on why it should hold, and list each query spent on it with locator, approach and yield.

**Record a completed chain.** When a result file proves last round's missing statement exactly as stated and the chain needs nothing more, mark [GOAL] PROVED (or REFUTED). The verify queries then carry the whole chain, spliced from the answer files.